# User IDs and Channel IDs in the Claude Code Discord Plugin Compared

Discord labels users and channels with snowflakes, which are numeric IDs. The Discord plugin for Claude Code, published in Anthropic's claude-plugins-official repository, uses both kinds for different jobs.

| | User snowflake | Channel snowflake |
| --- | --- | --- |
| Purpose | Entry on the allowlist | Key for an enabled guild channel |
| Example | `184695080709324800` | `846209781206941736` |
| How to copy | Right-click the user, Copy User ID | Right-click the channel, Copy Channel ID |
| Add | `/discord:access allow <id>` | `/discord:access group add <channel-id>` |
| Remove | `/discord:access remove <id>` | `/discord:access group rm <channel-id>` |

Copying either kind starts from the same switch: **User Settings → Advanced → Developer Mode** in Discord. A person looking for their own ID right-clicks their avatar in the lower-left.

On the user side, the allowlist holds snowflakes rather than usernames because a username is mutable and a snowflake is permanent. Manual entry is not always necessary. Pairing, the default flow in which an unknown sender receives a code that the owner approves, captures the ID automatically.

On the channel side, nothing is active until it is added. Guild channels, meaning channels inside a Discord server, are off by default and are opted in one at a time. The entry must be the channel's snowflake, not the guild's ID. Threads are the exception to individual opt-in: a thread inherits the status of its parent channel and needs no separate entry.